Replay protection in Workload Identity Federation can be given up for an issuer, and doing so affects all federation rules on that issuer, including rules for workloads that rotate tokens without trouble. The trade is meant for one case: a token source too slow to deliver a new JWT before each exchange for a Claude API access token, so exchanges keep failing with `jti_reused`. Faster rotation is the preferred remedy. When that is impossible, the last resort is disabling the issuer's `check_jti`.